`match`, `target`, `workspace_id`, `oauth_scope` and `token_lifetime_seconds` appear together in this Anthropic federation rule, which uses Workload Identity Federation to trust GitHub Actions runs on a repository's `main` branch. `match` checks the subject prefix, the audience and the `repository_owner` claim. `target` points to a service account, the scope is `workspace:developer`, and the token lifetime is 600 seconds.

```json
{
  "name": "gha-main",
  "issuer_id": "fdis_...",
  "match": {
    "subject_prefix": "repo:your-org/your-repo:ref:refs/heads/main",
    "audience": "https://api.anthropic.com",
    "claims": {
      "repository_owner": "your-org"
    }
  },
  "target": {
    "type": "service_account",
    "service_account_id": "svac_..."
  },
  "workspace_id": "wrkspc_...",
  "oauth_scope": "workspace:developer",
  "token_lifetime_seconds": 600
}
```